The admin screen of a food bank's volunteer-scheduling tool has room for a "Get help" link, and the developer wants to fill it with a single address. The tool writes shift reminders with Claude Models on Google Cloud (Anthropic managed): the Claude API, run by Anthropic and reached through the food bank's Google Cloud project.

One link won't do, because this offering has two support channels with different scopes.

| Channel | Handles | Address |
|---|---|---|
| Anthropic Support | Claude itself, including models, API errors, and rate limits | https://support.claude.com/en/articles/9015913-how-to-get-support |
| Google Cloud Support | The Google Cloud account, access, and billing | https://cloud.google.com/support |

The developer can show both links and label each by topic. A coordinator who is puzzled by an invoice then picks Google Cloud Support, and one who sees an API error picks Anthropic Support.